# Self-check: true or false on Managed Agents in Go

Each statement concerns Claude Managed Agents as used through the Anthropic Go SDK, where Managed Agents calls sit under the beta namespace `client.Beta`.

**1. Archiving an environment stops the sessions that use it.**
False. `client.Beta.Environments.Archive(ctx, environment.ID, anthropic.BetaEnvironmentArchiveParams{})` turns the environment read-only, and existing sessions carry on.

**2. Any environment can be deleted at any time.**
False. `client.Beta.Environments.Delete(ctx, environment.ID, anthropic.BetaEnvironmentDeleteParams{})` is possible only when no sessions reference that environment.

**3. One environment can be looked up without listing them all.**
True. `Get` retrieves an environment by ID, whereas `List` returns the environments:

```go
env, err := client.Beta.Environments.Get(ctx, environment.ID, anthropic.BetaEnvironmentGetParams{})
if err != nil {
    panic(err)
}
fmt.Println(env.ID) // env_...

environments, err := client.Beta.Environments.List(ctx, anthropic.BetaEnvironmentListParams{})
if err != nil {
    panic(err)
}
_ = environments
```

**4. A session's files are listed and downloaded through the same client namespace.**
False. The session-scoped listing uses `client.Beta.Files`, but the bytes of a listed file `f` are fetched through `client.Files`. The body is read in full and then closed:

```go
resp, err := client.Files.Download(ctx, f.ID, anthropic.FileDownloadParams{})
if err != nil {
    panic(err)
}
data, err := io.ReadAll(resp.Body)
resp.Body.Close()
if err != nil {
    panic(err)
}
fmt.Println(len(data))
```

**5. Every file in a session's listing can be downloaded.**
False. Each listed file has a `Downloadable` field, and requesting a file where it is false fails with a 400. A download loop therefore tests `f.Downloadable` first and moves past those files.